**Path spellings that could get around a request policy in srt**

Upstream servers disagree about dot segments, `%2e`, backslashes and repeated leading slashes, which lets a request pass a policy under one reading and be served under another. The Anthropic Sandbox Runtime (srt) calls a target ambiguous when normalising these features yields a path other than the one spelled. By default it stops such a request before consulting the `filterRequest` callback: nothing goes upstream, a violation is logged, and the client receives 400 with this header:

```
X-Proxy-Error: ambiguous-request-target
```

That default is the `"refuse"` value of `network.ambiguousRequestTarget`.